Rosa volunteers for an open-source mapping project and keeps its list of third-party tools, with the license of each noted beside it. A contributor has proposed a workflow step that runs an AI coding tool on GitHub, and she needs to fill in the entry.

The step calls `anthropics/claude-code-base-action@beta`, the Claude Code Base Action. It is a GitHub Action for running Claude Code within GitHub Actions workflows, and it can be used to build custom workflows on top of Claude Code. Its README states: "This project is licensed under the MIT License—see the LICENSE file for details."

Rosa records the MIT License for the Claude Code Base Action. For the terms themselves, she opens the LICENSE file that the README points to.